**Version history only covers my API calls, right? The agent edits files directly in its container, so I figured those edits go untracked.**

Those edits are tracked too. When you attach a memory store (public beta) to a Claude Managed Agents session through `resources[]`, it is mounted in the container as a directory, and the agent reads and writes it with ordinary file tools. A write from the agent to that mount produces a memory version, the same immutable `memver_...` snapshot your API calls produce, and its `operation` is `"modified"`.

This Python SDK call lists the modifications in a store, whether they came from the agent or from `memories.update`:

```python
for v in client.beta.memory_stores.memory_versions.list(store.id, operation="modified"):
    print(v.id)
```